**What a Claude Code mod hook has to work with**

An event handler (hook) in a Claude Code mod can act on the world outside the mod, read what the event is about, and hand the event onward. One argument serves each job, and the set is identical for all events. Acting outside the mod goes through the mods API, `$`, with namespaces like `$.command` and `$.ui`. Event details, such as the name and arguments of a tool call, arrive as plain data in `e`. Handing onward uses the next handler, `next`. This applies to Claude Code v2.1.287 and later.

```javascript
on('session.start', async ($, e, next) => {
  return next(e)
})
```